**Advice Column: "My Link-Checker Skill Has to Serve Three Audiences"**

*I wrote an Agent Skill that checks the links in our help articles. It installs an HTTP library and then requests each URL. Engineers use Claude Code, editors use claude.ai, and a publishing job calls the Claude API. Will one version suit everyone?*

It won't, because the Skill leans on the two things that vary most by surface: network access and package installation.

Your engineers have the easiest path. In Claude Code a Skill gets full network access, the same as any other program on their machines, so the URL requests can go out. Do look at how the library gets installed. Claude Code discourages global installs, and the Skill should install locally to avoid interfering with the user's computer.

Your editors are in less certain territory. On claude.ai, user or admin settings determine whether a Skill has full, partial or no network access. The checker could reach every link, only some of them, or none, so don't promise editors a result until you know their settings. The support article "Create and edit files with Claude" has more detail.

The publishing job is blocked twice. Skills on the Claude API have no network access, which rules out both external API calls and plain internet requests. They also cannot install anything during execution and are limited to pre-installed packages. Live link checking has to happen outside the Skill there. A Claude API version could still handle offline work, such as spotting malformed URLs in the article text.